**Q: We've got a few webhook endpoints and honestly not all of them were ever labeled. What will Anthropic's Terraform data source show for those?**

It shows an empty string. The `anthropic_beta_organization_webhooks` data source in the Anthropic Terraform provider (`anthropics/anthropic`, in public beta) gives each entry in its `items` list two human-readable fields. `name` is a short label for the webhook endpoint, and `description` holds notes about it.

Both are read-only Strings. `name` is an empty string when no label was given, and `description` is an empty string when no notes were given. An endpoint without a name still has an `id`, the ID of the webhook endpoint, which you can use to tell it apart from the others.